A veterinary scheduling app works out whether its agent was blocked by searching tool results for the word "denied". The search also matches appointment notes about denied insurance claims, so the log is full of false hits.

Claude Managed Agents reports the verdict as a field. Each `agent.tool_use`, `agent.mcp_tool_use` and `agent.custom_tool_use` event has a top-level `evaluated_permission` string, the outcome of the permission check: `"allow"`, `"ask"` or `"deny"`. It is reported whichever permission policy governs the tool, so it works for `always_allow` and `always_ask` tools as well as `auto` ones.

```python
# event: a session event parsed into a dict
if event["type"] in ("agent.tool_use", "agent.mcp_tool_use", "agent.custom_tool_use"):
    print(event["type"], event.get("evaluated_permission"))
```

The Python snippet uses `.get` for a reason: some `agent.custom_tool_use` events come without the field, and indexing it directly would fail on those.